**Self-test: operating Enterprise Frontier Safeguards on Claude Platform on AWS**

These exercises cover Enterprise Frontier Safeguards (EFS), a beta feature configured in the Claude Console.

**1. Where do you confirm the destination of Safety Cases and Transcripts, the records your team reads?**
Select the workspace on the Workspaces page. Under **Data retention**, **Cases, transcripts** should name the bucket that you chose for **Safety Case and Transcript storage**. A missing field or a different bucket means contacting your Anthropic account team before any real traffic.

**2. The field says Not copied to your storage. Can you fix it yourself?**
Yes. On that workspace's Data retention page, pick your bucket under **Safety Case and Transcript storage** and click **Save**.

**3. How do you learn who reaches your Amazon S3 bucket and your customer-managed key?**
Read your own AWS CloudTrail logs. Report any unexpected caller to your Anthropic account team.

**4. A custom IAM policy allows `RegisterAccountExternalStorage`, which connects a storage destination. Name the five other storage actions.**
`ActivateAccountExternalStorage` runs **Test setup**. `GetAccountExternalStorage` views a destination, and `ListAccountExternalStorages` lists them. `UpdateAccountExternalStorage` changes a destination's display name, and `DeregisterAccountExternalStorage` deletes a destination. All six are `aws-external-anthropic` actions, allowed on `Resource: "*"`.

**5. The same policy grants `sts:GetWebIdentityToken`. Is the AWS STS part complete?**
No. The IAM principal also needs `sts:TagGetWebIdentityToken`. A custom policy must grant both, while `AnthropicFullAccess` already contains the two.